Students using a science-competition practice site abandon the page while Claude Opus 5.5 works on a solution. The developer has added a loading animation but needs real speed. On the Claude API, lowering the effort parameter, which governs thinking, tool calling, and self-verification, often shortens a task, at a cost in accuracy.

Anthropic compared Claude Opus 5.5 at `low` with its Messages API default, `medium`:

| Benchmark | Time for a typical task | Score | Attempts per task |
| --- | --- | --- | --- |
| DRACO | 84% less | 13.3 points lower | 3 |
| HLE | 30% less | 3.4 points lower | 3 |
| Internal physics problems | 47% less | 14.0 points lower | 4 |

Both the time saved and the points lost differ widely by task. The developer should run each level on the site's own problems, in separate sessions, and decide whether the speed justifies the wrong answers.